**Attaching server context to an MCP sampling prompt**

Context from the requesting server, context from every connected server, or no extra context at all: a Model Context Protocol (MCP) server can ask for any of these when it requests an LLM completion through the client. The matching values are `"thisServer"`, `"allServers"` and `"none"`, and they belong to the sampling parameter `includeContext`. The first two carry a deprecation in the `2026-07-28` specification. That revision also deprecates sampling itself, and clients are not obliged to honor the parameter.